**`list_tools()` and `call_tool()` on a custom MCP client**

`list_tools()` and `call_tool()` are the two key methods of a custom Python client for the Model Context Protocol (MCP), as built in the Claude Academy course "Building with the Claude API". `list_tools()` gets the available tools from the MCP server so that the application can send them to Claude, and it corresponds to a ListToolsRequest. `call_tool()` executes a tool when Claude requests it, and it corresponds to a CallToolRequest.